**Q: I'm used to big test suites, so I was going to write about fifty cases for my Agent Skill before running anything. Reasonable?**

That is far more than you need at the start. For Agent Skills evals (structured tests of a skill's output), begin with just 2-3 test cases. The advice is to avoid over-investing before you have seen your first round of results.

Starting small does not limit you, because the set can be expanded later. Write two or three cases in `evals/evals.json` inside the skill directory, run them, look at what comes out, and then add more cases from there.